**I assumed the Claude API deduplicates, so my thread code resends the last couple of messages for safety. Harmless?**

It isn't. On a message thread (beta), the API does not compare the messages in a continue request with the ones it has already stored. A message you resend can end up in the conversation twice, or the request can fail with an error. One concrete failing case is a continue request whose `messages` list starts with the previous response: that returns an error.

Change your code to send strictly what came after the response named in `previous_message_id`. You should still keep a full local copy of the conversation, but it belongs in a new create request when a thread has to be replayed, not in a continue request.